Searching and reading email from Claude relies on tools whose names point to what they handle. Search across mail and calendar goes with `query_email_and_calendar`; threads with `list_threads` and `get_thread`; messages and attachments with `get_message` and `get_attachment`. The group also contains `get_labels` and `list_splits`. These seven tools are part of the Superhuman Mail plugin in the Claude marketplace.